**Q: I'm writing error handling for reading a Claude Tag Bundle Target. Which failures are specific to that call?**

Get Bundle Target, the beta Claude API endpoint at `GET /v1/organizations/claude_tag/bundles/{bundle_id}/targets/{target_id}`, lists four specific error codes, and every one comes with HTTP status 403:

- `api_key_scope_missing`
- `claude_tag_writes_not_enabled`
- `compliance_configuration_restricted`
- `organization_level_scoped_api_key_required`

These four aren't the full set of failures. Any method can also return the general HTTP errors, so keep a default handler. This endpoint additionally answers 404 when `target_id` belongs to another Bundle's Bundle Target or the Bundle Target was detached.